**Claude Code won't let me add a marketplace and mentions `extraKnownMarketplaces`. What triggers that, and did the add partly go through?**

Nothing was registered, because Claude Code refused the add. The message is:

```text
Cannot add marketplace "<name>": its source doesn't match its extraKnownMarketplaces entry in user or managed settings
```

A marketplace is a plugin catalog, and its `marketplace.json` gives it a `name`. `extraKnownMarketplaces` is the setting that declares marketplaces along with their sources. The refusal happens when that `name` already has an `extraKnownMarketplaces` entry in your user settings or managed settings, and the source you gave differs from the one the entry lists. You can either use the declared source or change the declaration. This wording applies from Claude Code v2.1.287.